A recipe site translated 5,000 recipes in bulk, and the lasagna page now shows instructions for lemon tart. The Java importer paired the first result with the first recipe in its list, the second with the second, and so on.

Results from the Message Batches API, which processes Messages API requests asynchronously, arrive in any order. Position says nothing about which request an answer belongs to. The link is the custom ID, a label that the developer sets on each request with `.customId(...)` and reads back from each result with `customId()`.

Using the recipe's own key as that label makes the match direct:

```java
try (StreamResponse<MessageBatchIndividualResponse> results =
        client.messages().batches().resultsStreaming(batch.id())) {
    results.stream().forEach(response -> {
        String recipeId = response.customId();
        System.out.println("Result for " + recipeId);
    });
}
```

The importer then looks up the recipe by `recipeId`.